An advisor with no custodian connected will see neither open account alerts nor scheduled transfers in a client review prep document, and will not see them labeled "pending". The same holds when analytics didn't run: current positioning and the portfolio analytics block are simply absent, and nothing in their place reports that they were skipped. These omissions follow the rule that a "— pending" marker can refer only to a system the prep reads, set in the `/pre-meeting` template of Anthropic's Claude for Financial Advisors plugin.